**`/fast` in Claude Code cloud sessions**

`/fast` toggles fast mode for the current session when it is entered in a Claude Code cloud session, meaning a session that runs on cloud infrastructure. Two conditions apply. Fast mode has to be available on the account, and the session's environment has to have Claude Code v2.1.271 or later. The version that counts is the one in the session's environment.